# Migration note: a blocking approval tool becomes async

A release agent on the Claude Messages API (model `claude-opus-5-6`) has two custom tools, `request_signoff` and `deploy`. Sign-off takes minutes, and in the old design Claude received none of a turn's tool results until the slowest call returned. The team now moves `request_signoff` to async tools: the application answers the call at once with a `tool_result` block whose `status` is `"running"`, declares the wait tool in `tools`, and sends a second `tool_result` (the late result) when the reviewer decides. Async tools need no beta header of their own.

**What changes.** Claude goes on working while `request_signoff` is open, so a `deploy` call can show up before the reviewer has decided. The application's code has to stop that call. How Claude interprets a tool result is not a dependable brake.

**What the `deploy` handler needs:**

1. It rejects the call until the application's own records show a passed sign-off.
2. It reads the deployment's values from those records.

**How the record gets filled.** The reviewer, or the system that runs the check, writes it. Nothing that Claude sends qualifies as a source, and neither does text that a tool passes on.

**One new message type to handle.** If Claude ends its turn while sign-off is pending, the application can later send a `user` message made up only of late results. Suppose the old code contained a rule such as "a `user` message after a proposal means the user agreed." That rule has to go: the application assembled this message and no person wrote it. A `deploy` call in Claude's next response gains no approval from it and faces the same record check as any other.